Marcus, a systems administrator at an architecture firm, wants a single script that creates a group for new hires and also gives that group its roles. He notices a list of role identifiers in the response and looks for a way to fill it from code.

The list is the `role_ids` field of the `RBACGroup` object, and it shows the RBAC Role IDs attached to the group. On the RBAC Groups API, which is part of the Claude API and is available to Claude Enterprise organizations only, role attachment is read-only. Roles are attached in the admin settings. The work splits in two: his script creates the group with `POST /v1/organizations/rbac_groups`, whose body takes only `name`, and then an administrator attaches the roles in the admin settings.